A developer who needs a full Express.js server for Zoom webhook events has four pieces of setup to handle: the secret, the port, body parsing and request logs. One production example reads the secret with `process.env.ZOOM_WEBHOOK_SECRET`, chooses its port with `process.env.PORT || 3000`, registers `express.json()` as middleware, and prints a line per request holding an ISO timestamp, `req.method` and `req.path`. That server appears in `webhook-server.md`, one of the rest-api skill examples of the Zoom plugin under `partner-built` in anthropics/knowledge-work-plugins on GitHub.

```javascript
app.use(express.json());

app.listen(PORT, () => {
  console.log(`Webhook server running on port ${PORT}`);
});
```